**Q: Which call gives me the local sessions, and what headers does it need?**

Use the Claude Compliance API's "List local sessions" endpoint, `GET /v1/compliance/apps/sessions/local`. It lists local sessions, which ran in products such as Cowork or Claude Code, across the organizations that your API key may read. The `anthropic-version` header is required. The `x-api-key` header is optional, and this request leaves it out and sends the key as a bearer token:

```bash
curl https://api.anthropic.com/v1/compliance/apps/sessions/local \
    -H 'anthropic-version: 2026-10-21' \
    -H "Authorization: Bearer $ANTHROPIC_COMPLIANCE_API_KEY"
```

The sessions come back in the response's `data` array, and only organizations the key may read are covered.